An administrator who wants Claude Code to start only after a fresh download of remote managed settings gained a way to require that on April 4, 2026. Version 2.1.92 introduced a policy under which startup waits for the fetch to finish, and the CLI exits if the fetch fails. The policy setting that turns on this fail-closed startup is named `forceRemoteSettingsRefresh`.